`github_repository` is a resource type for the `resources` array of a CreateSession request in Claude Managed Agents (beta). It mounts a GitHub repository in the session. `url` and `authorization_token` are required, and `checkout` selects what to check out, such as the branch `main`. `mount_path` is optional and defaults to `/workspace/<repo-name>`.

```json
{
  "type": "github_repository",
  "url": "https://github.com/owner/repo",
  "authorization_token": "ghp_...",
  "mount_path": "/workspace/repo",
  "checkout": { "type": "branch", "name": "main" }
}
```